A postdoc receives two single-cell files from collaborators, and the values in them appear to be normalized already. He needs one combined object that is ready for batch correction.

For scVI, the unsupervised integration model, the scvi-tools reference `scrna_integration.md` in Anthropic's bio-research plugin prepares data this way:

```python
import scvi
import scanpy as sc

adata1 = sc.read_h5ad("dataset1.h5ad")
adata2 = sc.read_h5ad("dataset2.h5ad")

adata1.obs["batch"] = "batch1"
adata2.obs["batch"] = "batch2"

adata = sc.concat([adata1, adata2], label="batch")

if hasattr(adata, 'raw') and adata.raw is not None:
    adata = adata.raw.to_adata()

adata.layers["counts"] = adata.X.copy()
```

Each dataset is loaded with `sc.read_h5ad`, given a batch annotation in `obs["batch"]`, and concatenated. The workflow runs on raw counts, so when data is normalized the counts are recovered from `.raw` with `to_adata()`. The last line copies them into a layer named `counts`, which the later gene selection and model setup steps read.